**Briefing: LinkedIn Ads by Markifact**

LinkedIn Ads by Markifact is a plugin listed in the Claude marketplace. It lets a user create, manage and report on LinkedIn Ads in Claude. The work is done by a component that the listing calls Markifact's LinkedIn Ads MCP, and the listing assigns it three kinds of task, which match the three verbs "create, manage and report."

*Creating.* According to the listing, Markifact's LinkedIn Ads MCP builds campaigns, lead gen forms and ads. Three ad formats are named: image ads, video ads and document ads.

*Managing.* The listing says that the MCP handles three advertising controls, namely budgets, bids and targeting.

*Reporting.* Two breakdowns are named for reports. The MCP reports by job title and by company, according to the listing.

One condition applies to the creating and managing work. In the listing's words, "Every change waits for your approval." A new campaign, a new lead gen form, a new ad and an adjustment to a budget, a bid or targeting are all changes, so by that description each one is held until the user approves it.

These capabilities, and the approval step, are the claims of the plugin's Claude marketplace listing, which is published at claude.com/marketplace/plugins/linkedin-ads-by-markifact.